`learning-commons-kg.md` is a reference file inside the `k12-lesson-differentiation` skill in the GitHub repository anthropics/k12-teacher-skills, at `plugin/skills/k12-lesson-differentiation/references/learning-commons-kg.md`. The skill adapts an existing lesson into below, at and above proficiency-level versions. The file holds one call sequence per subject for the Learning Commons Knowledge Graph, a Claude connector that gives access to academic standards. It applies in Step 2 of the skill, and only when that connector is available. Without the connector, the file is skipped entirely and the fallback in SKILL.md Step 2 is used.